**Q: Why didn't Genspark switch to an agent loop sooner? The idea had been around.**

Genspark's CTO Kay Zhu had been thinking about it since 2023. A ReAct-style agentic loop is one in which a model decides each next step rather than following a fixed plan, and Zhu called the idea "very elegant." According to Anthropic's customer story, he tested it against every new frontier model that came out, roughly every three months, for two years. The failures in those tests were always the same: the model fell into infinite loops, hit the same error repeatedly, or failed to recognize when it had enough information to stop. Zhu's result changed only in early 2025, when he tried the loop with Claude Sonnet 3.7.